An IT director has been asked whether a coding assistant should be licensed only to developers or offered more widely. He assumes that people who do not write software would leave it unused. The experience of Cox Communications, a broadband provider with 15,000 employees, points the other way. According to the Claude case study dated June 29, 2026, Cox scaled to about 2,500 Claude Code users, and more than half of them worked outside engineering. Non-engineers were thus the majority of users. The case study also names the difficulty involved: among the challenges of adopting AI at that size was getting people who had never written code building safely, along with standardizing on tools teams could trust and deciding what was worth building.